A university IT team removes a large, busy course project from claude.ai at the end of term. The request fails partway with a server error, and the developer decides nothing changed and that she can still export the work tomorrow.

That assumption can lose data. With Delete project in the Compliance API (Claude Enterprise organizations only), deleting a project in the new projects experience that has many sessions can take several calls. A 503 with no error code, or a 429, can come after some of the project's sessions are already deleted. Those sessions stay deleted; the error doesn't bring them back.

Her job should export the sessions, attachments, and owner's chats it must keep before the first delete call. It should then expect multiple calls, repeating under the retry rules until a 200 arrives or a response carries `x-should-retry: false`.